A retail group recently sold one of its subsidiaries, and Ines, the Primary Owner of its Claude Enterprise organization, was told that the subsidiary's Microsoft directory had been detached from Claude. Rather than relying on a chat message, she wants a record of it.

Claude Enterprise audit logs write `org_entra_tenant_unlinked` when a Microsoft Entra tenant is disconnected from the organization. The event's `event_info` has one field, `entra_tenant_id`, the ID of that Microsoft Entra tenant, so Ines can match it against the subsidiary's tenant.

She goes to Organization settings > Data and Privacy and clicks "Export logs". The export covers the past 180 days, and the download link arrives by email, possibly after a delay, and stays active for 24 hours. Audit logs are available only to Enterprise organizations.